**Worked Example: A Nonprofit Plans Its Next Appeal with Claude**

A development director at a nonprofit has a year of results from several fundraising channels and one written appeal. She wants to know where to put her effort and how to reuse the appeal.

**Step 1: Compare the channels.** Claude can analyze fundraising performance across email, events, direct mail, social media, and other channels. She shares her figures and writes:

> "These are last year's results for email, events, direct mail, and social media. Which investments had the highest return, and how should we allocate resources?"

The purpose of the analysis is to find the highest-return investments and to optimize how resources are spread, so that fundraising has maximum impact.

**Step 2: Reuse the appeal.** Claude can take a single piece of content and transform it into multiple formats, each adapted to a different platform and audience. She asks:

> "Turn this appeal into an email for past donors and a social media post for people new to us."

**Step 3: Point colleagues to training.** Claude Academy has two tutorials for nonprofits. Her team members get "Claude for nonprofits partnership guide for all users," which takes 2 minutes. The organization's administrator gets "Claude for nonprofits partnership success guide for admins," which takes 4 minutes.

**Step 4: Support the rollout.** That administrator is also bringing Claude to the whole organization. Claude Academy offers admins and IT staff guides on identity, governance, and enablement, and it lists the "Claude Enterprise Administrator Guide," a 20-minute tutorial.